The Claude Connectors API, which includes `GET /v1/organizations/connectors` for listing the remote MCP servers an organization has added for its members, is in beta. Claude Enterprise organizations are the only ones that can use it. Two groups are explicitly excluded: Claude Platform (Claude Console) organizations, and organizations with HIPAA readiness enabled.